Priya maintains starter templates for a web agency, and every new project needs a different mix of packages. She wants a setup command that lets a developer tick whichever ones apply. Pattern 5, Dependency Selection, in the interactive-commands reference of the plugin-dev command-development skill (anthropics/claude-plugins-official) is an example Claude Code slash command for this job. It uses AskUserQuestion, the tool that puts questions to the user while a command runs, with multi-select turned on so that any combination can be chosen:

```markdown
---
description: Select dependencies with multi-select
allowed-tools: AskUserQuestion
---

Use AskUserQuestion with multiSelect:

Question: "Which libraries does your project need?"
Header: "Dependencies"
multiSelect: true
Options:
  - React (UI framework)
  - Express (Web server)
  - TypeORM (Database ORM)
  - Jest (Testing framework)
  - Axios (HTTP client)
```

For each library the developer selects, the example command adds it to the package.json dependencies, generates sample configuration, creates usage examples and updates the documentation.